Get Chat Project Usage, the beta Claude API endpoint for per-project activity metrics, can be called from a shell with one curl command. All of its query parameters are optional, and the minimal call sends none of them, only the URL and two headers:

```bash
curl https://api.anthropic.com/v1/organizations/analytics/apps/chat/projects \
    -H 'anthropic-version: 2026-10-21' \
    -H "Authorization: Bearer $ANTHROPIC_API_KEY"
```

The endpoint is available to organizations on a Claude Enterprise plan, and the key stored in the `ANTHROPIC_API_KEY` environment variable must have the `read:analytics` scope.